**Stable, variable and absent patterns in exam-forecast**

After reading each past exam, the exam-forecast skill in the law-student plugin of Anthropic's claude-for-legal repository compares the exams and sorts its findings into three groups.

| Kind of pattern | Definition | What falls under it |
|---|---|---|
| Stable | Appeared in most or all past exams | Subject weights, question style, professor hobby horses |
| Variable | Appeared in some exams but not all | Policy essays, open-book vs. closed-book differences, take-home vs. in-class differences |
| Absent | A mismatch between past exams and the class | Topics taught but never tested; topics tested but missing from the current syllabus |

A hobby horse is a topic the professor keeps testing. The skill's own illustration is a professor who "always tests third-party beneficiaries even when it's a minor topic in class". For a stable question style, it offers "always one long issue-spotter + two short-answer hypos", where a hypo is a hypothetical fact pattern. Its example of a variable pattern is a policy essay that showed up in 2 of 4 past exams, usually when the semester covered a policy-heavy topic late.

The two absent cases call for different handling. A topic covered in class that past exams have never tested should not be skipped, but it should not receive heavy weight either. A topic that past exams tested but that the current syllabus leaves out is probably not coming back.

Where the exams came from limits how far any of these groups can be trusted. When the past exams belong to different courses by the same professor, the skill holds that question style and the policy-versus-doctrine ratio carry over to the upcoming exam, while subject-specific patterns do not.